**IP allowlist endpoints in the Claude Admin API: who gets them, and are they past beta?**

They're still in beta, and both organization types that the Admin API supports can call them: Claude Enterprise (claude.ai) organizations and Claude Console organizations. That sets them apart from other beta offerings such as the Claude Tag API, the project tag endpoints and the Claude Code Managed Settings API, which only Enterprise organizations can use.

Organizations on the claude.ai Team plan have no Admin API access at all. The IP allowlist endpoints also aren't among the Admin API endpoints available on Claude Platform on AWS.